Removing a single key from a Claude Managed Agents memory store's metadata on Amazon Bedrock does not require resending the other keys. Send that key with `null` and it is removed, or send it with a string to add or replace it. Anything omitted stays as it was. This is how the optional `metadata` parameter (map or null) behaves in the beta call `POST /anthropic/v1/memory_stores/{memory_store_id}`, which updates a store of agent memories.

```json
{"metadata": {"owner": null}}
```